An overnight script that Kwame wrote for a podcast network stopped with an error about an undefined variable. His loop assigned the result only after finding Claude's tool call in the reply, and one reply contained no match.

The April 2024 Claude Cookbook recipe on JSON extraction with tool use (Anthropic Python SDK, `claude-haiku-5-5`) handles this case. It sets the result variable to `None` before scanning `response.content`, and prints a fallback message when no matching `tool_use` block, the part of a reply that carries a tool call, turns up:

```python
json_summary = None
for content in response.content:
    if content.type == "tool_use" and content.name == "print_summary":
        json_summary = content.input
        break

if json_summary:
    print("JSON Summary:")
    print(json.dumps(json_summary, indent=2))
else:
    print("No JSON summary found in the response.")
```

With this structure, Kwame's variable always exists, and a missing tool call produces a readable message.